**Q: How can I tell from the shape of a job whether a Claude orchestrator is worth building?**

Check whether there is bulk to hand off. An orchestrator, where a frontier model plans and delegates to cheaper workers, buys something only when the job has many independent pieces, ideally too many for one context window. On work larger than any context window, Anthropic measured about half the cost of the frontier model solo, for a lower score.

If the job is one dependent chain, or fits in a single context, the orchestrator pays for a plan, a handoff and a merge that a single model gets for free. In every such case measured, the coordinator's model alone at lower effort came out ahead.